# Undoing changes that Claude Code made

Suppose Claude Code, Anthropic's coding agent, has edited files in a direction you don't want. The right undo depends on whether the changes have been committed to git. If they have, reverse them the usual way with `git revert`. If they haven't, you can return to an earlier checkpoint, because each prompt you send causes Claude Code to record one automatically. The command that performs this rollback inside the session is `/rewind`.